A mobile app's backend developer is working with Claude on a crash that only shows up for real customers. So far she has been paraphrasing the failure from memory and pasting in fragments of log output, and she would rather Claude see exactly what broke.

The Sazabi connector addresses this. Sazabi is an AI-native observability and security platform that ingests logs and traces from across a user's stack, and its listing in the Claude marketplace says the connector can pull production context into a coding session. The purpose given is that Claude can then fix bugs with the real errors and stack traces in hand. A stack trace is the record of function calls that led to an error. With the connector added, the developer can have Claude work from that production evidence instead of her summary.